**I'm writing a Linux bot that grabs raw Zoom video frames. Is there a memory setting I need to get right at init time?**

Yes. The video-sdk/linux skill in the partner-built Zoom plugin (in Anthropic's knowledge-work-plugins repository) says to always use heap memory mode for raw data in the Zoom Video SDK for Linux. Raw data means the unrendered media your code handles itself, such as YUV420 video frames and PCM audio. You set the mode on the initialization parameters:

```cpp
init_params.videoRawDataMemoryMode = ZoomVideoSDKRawDataMemoryModeHeap;
```

The skill applies the same value to the screen-share and audio fields, `shareRawDataMemoryMode` and `audioRawDataMemoryMode`. This setting is relevant to most Linux video work, since the Linux SDK has no Canvas API and the Raw Data Pipe is the only option there.